**Q: If I create an RBAC Group through the Claude Platform Organization API, it gets marked with source type `"direct"`, correct?**

Correct. An RBAC (role-based access control) Group created via the API has source type `"direct"`, whereas groups provisioned by an identity provider have source type `"scim"`. These endpoints create and read groups:

```
POST /v1/organizations/rbac_groups
GET /v1/organizations/rbac_groups
GET /v1/organizations/rbac_groups/{rbac_group_id}
```

The `POST` creates an RBAC Group in the Claude Enterprise tenant. A `GET` on the same path lists the tenant's RBAC Groups, and adding `{rbac_group_id}` retrieves one group by ID.